Marta leads engineering at a logistics firm and has decided that her specialized agents should work as peers, with no supervisor handing out tasks. She now wants to know how such agents can keep each other informed.

Anthropic's "Building Effective AI Agents" guide answers this in its chapter on common architecture patterns. It calls peer-to-peer designs collaborative systems and names three implementation variations, which differ in how agents coordinate and share context. In group chat orchestration, agents discuss the work in a shared conversation thread. In event-driven coordination, they exchange events that act as structured updates. In blackboard architectures, every agent reads from and writes to a central knowledge repository. Marta's choice among the three is therefore a choice of medium: a conversation, a stream of events or a collective memory.